A backend engineer named Tomás is told that the mobile team's new iPhone video app for fitness classes will need tokens. He asks which part of the app will request them and where they get signed.

His answer is in the iOS architecture recommended by the video-sdk skill of the Zoom plugin, a partner-built Claude plugin in the anthropics/knowledge-work-plugins repository on GitHub. Between the app's interface and the Zoom Video SDK for iOS sits a layer named the Session Store / Coordinator. That layer calls a Token API, and the Token API passes the request on to a component labeled "Server JWT Signer", which signs JWTs (JSON Web Tokens) on the server.

The chain therefore runs from store to Token API to signer. Tomás works on the server end of it, while the mobile team places the Token API call in the store, not in the SwiftUI or UIKit screens.